**No sign-ins, sign-outs or restarts during the package swap**

Signing in to Windows, signing out and restarting are all off limits from the moment an administrator removes the standard Claude Desktop on third-party (3P) package until the offline package has been provisioned successfully. Throughout that interval the app is unavailable to every user of the device. Windows may also delete a folder in each profile, for instance at sign-in. The folder in question is `C:\Users\<user>\AppData\Local\Packages\Claude_pzs8sxrjxfjjc`.